Claude Code is able to open prototypes created in Claude Design. This gives an engineer the actual artboards, which are the individual screens on the design canvas, and the components placed in them as the basis for implementation. The engineer doesn't have to work from a screenshot. How the design is opened depends on whether it was made in a Claude Code session or somewhere else, such as a conversation on the web or in the desktop app.